In Lisbon, the developer of a surf-lesson scheduler has Claude account login working for her testers and wants to open it to everyone. Her Claude Console organization has its default workspace in the EU, and she wonders whether switching to another workspace would let her submit.

It wouldn't. Sign in with Claude, currently in beta, sends reviews only from the organization's default workspace. When that default workspace is in the EU, the Console can't send an OAuth app for review at all. The same limit covers later changes to the app, such as a new name, logo, or homepage: the Console can't send those for review either.

In both cases, the route is to contact Anthropic support at https://support.claude.com/en/articles/9015913-how-to-get-support. Until the app is approved, it remains limited to its test users.